**Retiring a home-made spending counter**

At an online tutoring company, two teams share the Claude API: one builds homework hints and the other builds quiz generation. To stop either team from using more than its share, a developer wrote a small proxy that counts requests and cuts a team off by hand-tuned rules.

Workspaces in the Claude Console organization cover this need. Every such organization has a default workspace, and more can be added, for example one for each team or one for each environment. A workspace that is added can have its own members and its own spend and rate limits.

The developer adds a hints workspace and a quiz workspace, puts each team's people in theirs, and sets spend and rate limits on each. Every request to Claude runs in one workspace, so each team's calls run in the workspace set up for it.